**Claude Tag skills and plugins: where are they in the admin settings?**

They're on the **Skills and plugins** tab. Go to the Claude Tag admin page at `claude.ai/admin-settings/claude-tag`, look below the organization-wide settings for **Claude's access**, and select that tab. It holds the skills and plugins Claude uses anywhere in Slack.

**Skills and plugins** is one of five tabs under **Claude's access**; the others are **Bundles**, **Claude's connectors**, **Personal connectors**, and **Channels**. Plugins can also be part of a bundle, which is a named set of connectors, repositories, domains, plugins, and instructions that you add to more than one place. Claude Tag is available on Team and Enterprise plans.